# Self-test: supported, rejected, or merely accepted?

A request that the Claude API accepts is not proof that every schema keyword takes effect. These questions cover structured outputs, the feature that constrains JSON outputs and strict tool inputs (`strict: true`) to a JSON Schema. Some rules and limits differ on Claude 5.5 and earlier models.

**1. `{"type": "string", "maxLength": 60}`**
Accepted but not enforced. The same holds for `minLength`. Your code has to verify string lengths.

**2. `{"type": "string", "format": "ipv6"}`**
Supported. The full list of formats is `uuid`, `uri`, `hostname`, `email`, `ipv4`, `ipv6`, `date`, `time`, `date-time`, and `duration`.

**3. `{"type": "string", "example": "blue"}`**
Accepted but not enforced. Position decides the outcome: `example` returns a 400 error on an object or beside `anyOf` or `$ref`. Pydantic's `ge`, `gt`, `le`, `lt`, `multiple_of`, `max_digits`, and `decimal_places` follow that rule too.

**4. `{"allOf": [{"type": "string"}, {"type": "integer"}]}`**
Rejected with a 400 error, because the two members conflict on `type`.

**5. An `allOf` with two members, one of which is `{"$ref": "#/$defs/base"}`**
Rejected with a 400 error. Once `allOf` lists two or more schemas, none of them may directly contain `$ref`, `anyOf`, or `allOf`. Apart from the cases in questions 4 and 5, `allOf` is supported.

**6. A comment object whose `replies` items are `{"$ref": "#"}`, placed outside `$defs` and `definitions`**
Accepted by the API, but recursive schemas are not supported. Model the thread as a flat array and give every comment a field that names its parent.